To shorten a long Claude conversation that runs on a message thread (beta server-side storage on the Messages API, header `message-threads-2026-08-12`), produce a summary in your application code and begin again from it. The summary goes in `messages` like any other message, and the request includes `system`, `tools` and `"thread": {"type": "create"}`. A new thread is required because stored turns can't be swapped out: message threads are append-only.